# Worked Example: Redacting a Memory Version on Google Cloud (Anthropic Managed)

A team reaches Claude through Google Cloud (Anthropic managed) and keeps memories in a memory store. One memory was saved with the wrong text and then corrected. Every change to a memory adds one memory version, an entry in its history, so the correction added a new version and left the earlier one untouched. Only redaction can change a version after it exists, so the team calls the beta Redact a Memory Version endpoint on the earlier one.

```bash
curl https://claude.googleapis.com/v1/projects/$ANTHROPIC_GOOGLE_CLOUD_PROJECT/locations/global/workspaces/$ANTHROPIC_GOOGLE_CLOUD_WORKSPACE_ID/invoke/v1/memory_stores/$MEMORY_STORE_ID/memory_versions/$MEMORY_VERSION_ID/redact \
    -X POST \
    -H 'Content-Length: 0' \
    -H 'anthropic-version: 2026-10-21' \
    -H 'anthropic-beta: agent-memory-2026-07-22' \
    -H "Authorization: Bearer $(gcloud auth application-default print-access-token)"
```

The URL holds the Google Cloud project and the workspace ID, with the location set to `global`. The bearer token is printed by `gcloud auth application-default print-access-token`.

The endpoint's example 200 response shows the field layout with placeholder values:

```json
{
  "id": "id",
  "created_at": "2019-12-27T18:11:19.117Z",
  "memory_id": "memory_id",
  "memory_store_id": "memory_store_id",
  "operation": "created",
  "type": "memory_version",
  "content": "content",
  "content_sha256": "content_sha256",
  "content_size_bytes": 0,
  "created_by": {
    "session_id": "x",
    "type": "session_actor"
  },
  "path": "path",
  "redacted_at": "2019-12-27T18:11:19.117Z",
  "redacted_by": {
    "session_id": "x",
    "type": "session_actor"
  }
}
```

Two pairs of fields mirror each other. `created_at` and `redacted_at` hold timestamps. `created_by` and `redacted_by` hold objects, which in this example contain a `session_id` and the `type` value `"session_actor"`. The top-level `type` is `"memory_version"`, and `operation` shows the example value `"created"`.